A freelancer named Dario is wiring up a returns chat for a clothing shop in Python. His draft makes a fresh list for every customer message, so each question reaches Claude with nothing before it.

The Claude API doesn't remember earlier messages, so one list has to live for the whole conversation. Dario starts it empty and passes that same list to a helper each time the customer writes:

```python
history = []

ask(history, "My rain jacket from order 4821 was delivered on November 2. "
             "It's unworn, but a size too small.")
response = ask(history, "Can I still return it?")
```

Here `ask` is a function that the app itself defines, with the job of saving the messages in `history` and sending Claude the whole list. Since both calls share `history`, the second question travels with the jacket details.